**Q: We have a Claude Managed Agent that closes stale Linear issues, and another that sits behind a chat box. I can't think of a sensible rubric for either. Am I missing something?**

No, neither job calls for a rubric. Start both sessions with `user.message`.

The outcome kickoff, `user.define_outcome` plus a rubric, is the default when a job produces one deliverable. Your Linear agent changes records in an outside system instead of producing an artifact, so it belongs with `user.message`. The chat agent runs a conversational session, which also uses `user.message`. A third group gets the same treatment: agents that answer a stream of questions or requests, where you don't define an outcome per answer. A session takes one kind of kickoff only, so skip `user.define_outcome` for these two.